A helpdesk product answers tickets in real time from one production workspace, signs requests with AWS SigV4, and needs no batches or files. Its developer wants only the permissions that job requires. On Claude Platform on AWS, a custom IAM policy with a single Allow statement does it, using the workspace ARN as the `Resource`:

```json
{
  "Version": "2012-10-17",
  "Statement": [
    {
      "Effect": "Allow",
      "Action": [
        "aws-external-anthropic:CreateInference",
        "aws-external-anthropic:CountTokens",
        "aws-external-anthropic:GetModel",
        "aws-external-anthropic:ListModels",
        "aws-external-anthropic:GetWorkspace"
      ],
      "Resource": "arn:aws:aws-external-anthropic:us-west-2:123456789012:workspace/wrkspc_01AbCdEf23GhIj"
    }
  ]
}
```

These five actions cover synchronous messages, token counting, model lookups, and reading the workspace. The developer substitutes the real region, account ID, and workspace ID. The policy assumes SigV4; a principal using an API key also needs `CallWithBearerToken` allowed on `Resource: "*"` in a separate statement.